**Why a custom checkout filter didn't run**

Priyanka's data team defined a custom git filter driver in their repository's `.git/config` to transform certain files on checkout. She notices that in working copies made with `claude --worktree`, those files arrive untransformed, although a year of habit told her otherwise.

Claude Code skips filter drivers defined in the repository's own git config when it creates a worktree, which is a separate working directory for a session. The rule covers Git LFS and every other filter driver defined there. The reason is that a filter driver is a shell command, and anything able to write to the repository, Claude included, could have placed one in that config.

Her memory of the earlier behavior fits the version history: before v2.1.247, Claude Code ran those drivers during worktree creation. When the skipped driver is Git LFS, running `git lfs pull` inside the worktree fetches the real files.